How much of what a company earns should go to marketing? Priya, the finance lead at an established firm selling accounting software to other businesses, has to put a number in next year's plan.

One answer is the percentage-of-revenue method in the `campaign-plan` skill of Anthropic's marketing plugin (anthropics/knowledge-work-plugins), which sizes the marketing budget as a share of revenue. The skill gives an industry benchmark of 5-15% of revenue. Business-to-business (B2B) companies typically sit at 5-10%, and business-to-consumer (B2C) companies at 10-15%. Startups and growth-stage companies often invest more, at 15-25% of revenue.

Priya's company is B2B, so on $4 million of revenue the typical 5-10% range works out to $200,000 to $400,000. A growth-stage company with the same revenue would, by the skill's figure, often spend $600,000 to $1 million.